A warehouse operations manager has two wishes for Claude. She wants it to read the team's Slack messages, and she wants it to write shift summaries the way her supervisors always have. She can't tell whether these call for the same kind of setup.

They call for different ones. Anthropic's article "Extending Claude's capabilities with skills and MCP servers" (December 19, 2025) offers a rule: "If you're explaining how to do something, that's a skill. If you need Claude to access something, that's MCP."

Model Context Protocol (MCP) connects Claude to third-party tools, and a skill is procedural knowledge that teaches Claude how to do something. She can sort each wish by asking whether it is about reaching or about explaining. Reading Slack is access, so it needs an MCP server. The supervisors' way of writing a summary is an explanation, so it belongs in a skill.